Researchers at a publishing house load very long manuscripts into Claude Desktop. Their team wiki carries a reminder to switch the model picker to the larger-context option by hand, and people keep forgetting it.

An administrator can replace that reminder with a managed configuration subfield. Claude Desktop v1.21459.0 (2026-07-14) added the boolean `inferenceModels[].prefer1m`, which is set on an individual entry of the `inferenceModels` list. It makes that model's 1M-context variant the default picker selection.

One condition applies: the effect holds when that model is the default entry. The administrator therefore adds the subfield to the default model's entry, leaving the entry's other fields as they are:

```json
"prefer1m": true
```

A separate key, `modelPrefer1mContext` ("Default to 1M context"), arrived later in v1.28929.0 (2026-08-11).